A pharmacy's refill assistant sends patient details to the Claude API. Its Business Associate Agreement (BAA) with Anthropic covers protected health information (PHI) only when zero data retention (ZDR) is used. A developer wants a newer model that requires 30-day retention, such as Claude Fable 5.2, and plans to switch the workspace to **Standard data retention**.

With a BAA like this one, PHI must not be sent through a workspace that has 30-day retention. Changing models afterward wouldn't help, because the workspace setting covers requests to every model.

To use PHI with a model that requires 30-day retention, the pharmacy contacts Anthropic support (`support.claude.com`) or its account team about a separate HIPAA-ready organization. No PHI goes to that organization until they confirm it's ready.